**Q: My mouse wheel scrolls faster the longer I spin it when Claude Code is in fullscreen mode. Can I turn that off?**

That speed-up is mouse-wheel scroll acceleration, and Claude Code has a setting for it. Version 2.1.174, released on June 12, 2026, added `wheelScrollAccelerationEnabled`, which lets you disable scroll acceleration for the mouse wheel in fullscreen mode. The setting is about fullscreen mode specifically, so that is where you will notice the difference. If Claude Code doesn't seem to know the setting, run `claude --version` and make sure that you are on 2.1.174 or later.